**Sending exchange credentials as a JSON string**

Exchange credentials go to Tres Finance as a JSON string rather than as a JSON object, which is why the inner quotation marks are escaped:

```json
"{\"api_key\": \"...\", \"api_secret\": \"...\"}"
```

To assemble the string, Claude pairs each credential field's `mapping` key (`field.mapping`) with the value the user supplied. The tres-wallets-upload skill in the TRES Finance plugin for Claude Code places the result in the `platformKeys` variable of each exchange account passed to the `updateBatchInternalAccounts` mutation.